**Do unaccepted Claude Enterprise invites use up seats?**

*We have fewer free seats than our member count suggests. I always thought a seat was taken only when the person accepts the invitation. Am I missing something?*

Outstanding invites may explain the gap. If your Claude Enterprise plan draws members from a finite pool of purchased seats, an invite consumes a seat while it is still `pending`, before anyone accepts.

The seat goes back to the pool in three cases: you withdraw the invite, the invite expires, or you later remove the member. With the Admin API you can review invitations through `GET /v1/organizations/invites` and withdraw stale pending ones through `DELETE /v1/organizations/invites/{invite_id}`. When you estimate remaining capacity on such a plan, count pending invites along with current members.